If the downtime export does not land, so that availability, OEE (overall equipment effectiveness) and downtime are not computed for the day, the morning-plant-pulse skill in Anthropic's Claude for Manufacturing plugin says so near the top of its dashboard, never in a footnote. Any day stored with `data_complete: false` is declared in a single sentence, and a stale or missing export is listed first, carrying a `--warn` or `--critical` pill. The component holding these notices is the freshness banner, placed right below any safety block or first on the Today panel otherwise.